**Do projects copied from my earlier third-party configuration follow their instructions immediately? And where did the links go?**

That depends on your version of Claude Desktop on third-party (3P). The automatic copy brings over projects stored on your computer under the earlier configuration. In version 20.12914.0 or later, new tasks start using a copied project's instructions at once, except when the project was already on this computer.

On older versions, the instructions aren't used until you accept them. The same wait applies to any project that an older version copied, even if you have updated since.

Links are a separate matter. The automatic copy doesn't bring a project's links, so add them to the project again by hand.